An empty string is all Claude receives when a font foundry's packaging script hits a missing file. The foundry's developer captures only standard output from each command, and the shell's complaint went to standard error, which his handler throws away.

The bash tool on the Claude API (`bash_20250124`) is a client tool: Claude requests a command, the application runs it, and the application reports back in a `tool_result` block. That block should hold the command's output with stdout and stderr together. Claude doesn't run the command itself, so it depends on the application to pass along what the shell printed.

The developer changes his handler to collect both streams from the bash session and place the combined text in one `tool_result`. The "No such file" message now reaches Claude, which can request another command in the same session or respond with text.